**Q: I'm an owner on a Claude Enterprise plan. If I switch off email invitations for artifacts, what happens to people who were already invited?**

They can't open the artifact until the setting is turned back on. Accepted invitations aren't deleted, and pending invitations still expire 30 days after they were sent. There's one exception: colleagues invited at a domain your company has verified keep access while they're signed in to another organization under your parent organization and "Email invitations within your parent organization" is on. That setting is an Enterprise option. Email invitations are in beta, and on Team and Enterprise plans "Email invitations outside your organization" is in Organization settings > Artifacts.